An events agency lists each new concert on a dozen community calendar sites, all through web forms. Its developer maintains a separate brittle script for every site, while Claude Opus 4.7 only drafts the listing text. He would like the model to work inside the pages itself.

Claude Opus 5.6 supports the browser use tool, which is meant for tasks inside webpages. Filling in a calendar site's submission form is that kind of task, so the tool is a candidate to replace the per-site scripts. For code migrating from Claude Opus 4.7, 4.6, 4.5 or 4.1, this support is one of the changes that came with later model releases.

The developer moves the app's Messages API requests to `claude-opus-5-6` and gives the model the browser use tool for the form-filling steps.